**Q: Half of what my research agent does is trivial, like summarizing a fetched page. How do people use a smaller model for that without wrecking caching?**

They hand that work to a subagent, a separate conversation spawned for the sub-task, and leave the main loop on one model from start to finish. A Claude API prompt cache is scoped to the model that wrote it. If the main loop changes models for one step, the tools, system and messages caches are all lost, and no cache-preserving form of a model switch exists. With the subagent design, the cheaper model does the page summary in its own requests while the main conversation continues on its original model and keeps reading its cached prefix.